**Hey, my repo has a Python backend and an npm frontend. What would Claude typically run to test one and build the other?**

Both are common development patterns for Claude's bash tool. Tests with coverage use `pytest && coverage report`, and installing dependencies then building uses `npm install && npm run build`. Include the tool in your request, shown here with the Python SDK:

```python
client = anthropic.Anthropic()

response = client.messages.create(
    model="claude-opus-5-6",
    max_tokens=1024,
    tools=[{"type": "bash_20250124", "name": "bash"}],
    messages=[
        {"role": "user", "content": "Run the tests, then build the frontend."}
    ],
)
```

Claude names each command in a `tool_use` block, and your application runs it and returns a `tool_result`. Treat every command as untrusted input and run the session in an isolated environment, such as a container.